**The code execution tool produced a file and I have its ID. What's the Python to save it locally?**

It takes two calls with the Claude Files API: `client.files.download` fetches the file by ID, and `write_to_file` on the returned object writes it to the path you name.

```python
import anthropic

client = anthropic.Anthropic()

file_content = client.files.download("file_011CNha8iCJcU1wXNR6q4V8w")
file_content.write_to_file("output.txt")
```

Your file qualifies because downloads are limited to files made by the code execution tool or by skills; files that a user uploaded can't be downloaded. You need Anthropic Python SDK 0.124.0 or later for `client.files`, with no beta header. Amazon Bedrock and Google Vertex AI don't offer the Files API.